**Tempted to paste a key into a local Ruby script?**

Hardcoding a key is the thing to avoid when trying out Claude Managed Agents on a laptop. The better approach leaves credentials in the environment, for example in `ANTHROPIC_API_KEY`, and lets the client find them, which is what the constructor does when it gets no arguments:

```ruby
client = Anthropic::Client.new
```

An explicit alternative exists in the Ruby SDK, `Anthropic::Client.new(api_key: "your-api-key")`, and its use is limited to programs that have to inject one specific key.